Helping both engineers and less technical builders ship quality code by way of agents is the purpose of the company led by Michael Truell, who began writing code when he was 12. Truell is the co-founder and CEO of that company, Cursor, which Anthropic's Problem Solvers page profiles and describes as an AI-native coding platform.